`Tab Context` rendering has three exceptions in the Claude API's browser use tool (`browser_toolset_20260801`). The footer normally summarizes the tabs listed in a result's `browser_state` block, but it is left off even with the block present when:

- the result answers a `zoom` call;
- the result has no `text` block, unless its `browser_state` reports a download event;
- `tabs` is empty and the call carried no `tab_id`, which leaves no tab to name.